**Q: How much is Claude allowed to do at each alert level in the playbook's monitoring loop, and where is that set?**

Claude Academy's AI-native SDLC playbook defines response tiers in version-controlled config, a file called bands.yaml in its example. Each tier corresponds to how many standard deviations (σ) a reading sits above the metric's mean:

| Tier | Response |
|---|---|
| 1σ | The detection script only logs. |
| 2σ | The script invokes Claude read-only to diagnose. |
| 3σ | Claude may act, but only by opening a PR into the review gate or triggering a pre-approved runbook. |

A drift rule, such as eight readings in a row above the mean, counts as 2σ.